# Timeline: How Claude's Voice Mode Changed in 2026

Voice mode is the feature of the Claude apps in which a person speaks with Claude aloud instead of typing. Its development in 2026 can be followed in three stages.

**Earlier in 2026: hands-free conversation.** Anthropic added hands-free conversation to voice mode. By the company's account, this changed how people used the feature. They went beyond quick questions and began working through real business problems out loud, across longer sessions.

**Until July 23, 2026: one model.** During this period voice mode ran only on Claude Haiku. Anthropic had picked Haiku for speed, and it later described the trade-off by saying the model "kept conversations quick, but not always deep."

**July 23, 2026: the update.** Anthropic announced an update to voice mode with three changes:

- Voice mode began running on Claude Opus, Claude Sonnet and Claude Haiku.
- It could reach tools that the user had connected, such as Gmail and Slack.
- It spoke many more languages.

Anthropic described Opus and Sonnet as models designed for hard problem-solving.

**Rollout.** The update was released as a beta to all chat users on mobile, desktop and web. Anthropic noted that it works best from a phone. In the Claude mobile app, a user starts voice mode by tapping the sound wave icon.